**Bulk document intake in the Claude for Manufacturing `onboarding` skill**

Claude for Manufacturing is a plugin of skills for plant work, and its `onboarding` skill sets the plugin up for one plant. Step 2 of that skill, bulk document intake, collects the plant's own documents so that later questions cover only what those documents leave unanswered.

The order of steps matters here. Intake runs only after Step 1 has established which connectors are live, so the document list never requests something a live connector already supplies. The skill tells Claude to name the exact documents, in groups, and to tag every line a live connector covers, as in `(skip — NetSuite is connected)`. A plant can skip the step or run it again later by saying "here's more". The list itself, the routing table and the rules for mining each kind of file are kept in `reference/document-intake.md`.

Reading follows the rule "Classify first, deep-read second." The first pass looks at a header row or a first page only, and a file is read in full only if it routes to a setup step. A file that cannot be identified is entered by name on the gaps list, the record of what setup still lacks, and is asked about in one line.

What Claude reads is not treated as settled: "Mined is not confirmed." A mined value carries the label *inferred, from <file>* until the user says yes to it in its own step, where the question becomes *confirm or correct* with the file named. The production-day boundary is still asked directly in Step 4, whatever a shift calendar says.

Two kinds of value have further limits. Vocabulary and capability need two consistent sources, or Claude asks. A commercial rate found in a file follows Step 10 and is written only on a yes.